# Design note: structured outputs under load on the Claude API

**Context.** Our service uses structured outputs, sending the Claude API a JSON output schema with each request. The API has to compile these schemas, and we generate many distinct ones. Launch traffic will also rise quickly. This note records how we read 429 and 529 responses.

**429 from schema compilation.** A 429 may carry the error code `schema_compilation_rate_limit_exceeded`. It tells us that our organization has consumed its share of schema compile time. There are two remedies: retry later, or send fewer different schemas. We will retry later at run time and consolidate near-identical schemas in the codebase.

**529 from schema compilation.** Status 529, type `overloaded_error`, can mean that the API is unable to compile our schema right now. We retry later. A 529 may equally reflect a temporary overload, which can happen when traffic is high across all users, so we do not take it as proof that our own volume is at fault.

**429 from other causes.** The type `rate_limit_error` covers several further situations: an ordinary rate limit, the monthly spend cap of our usage tier, and a spend limit on the Claude Code workspace. Ramp limits matter most for launch. An abrupt jump in usage can draw a 429 even when we sit below our rate limits, so staying under them does not rule the error out.

**Decision.** Logs record the status, the error type and the error code for every failure. Dashboards count `schema_compilation_rate_limit_exceeded` separately from other 429 responses, because reducing schema variety addresses that code specifically.